Festival-goers chat with a Python bot about the film programme. Early on, Claude pulls a long set of synopses through a search function, and that text then stays in the conversation for every follow-up question. The developer would like it cached.

Prompt caching can apply to a tool result once the result carries `cache_control`. With the Python SDK's tool runner, the beta helper that runs Claude's tools in a loop, you add the field yourself and then append the edited result:

```python
runner = client.beta.messages.tool_runner(
    model="claude-opus-5-6",
    max_tokens=1024,
    tools=[search_programme],
    messages=[{"role": "user", "content": "Which documentaries screen on Friday?"}],
)

for message in runner:
    tool_response = None
    if message.stop_reason == "tool_use":
        tool_response = runner.generate_tool_call_response()

    if tool_response is not None:
        for block in tool_response["content"]:
            if block["type"] == "tool_result":
                block["cache_control"] = {"type": "ephemeral"}
        runner.append_messages(message, tool_response)
```

Both the assistant message and the edited response go into `append_messages`, which stops the runner from appending the unmarked original.